**Q: My snapshot test for a Claude Managed Agents async tools client (beta, Python SDK) fails every time. The agent on `claude-opus-5-6` deploys and drafts a release note. Shouldn't the text be identical on each run?**

No. Anthropic's tutorial client prints the text of each `agent.message` event, and both the wording and the order of those messages change between runs:

```python
case "agent.message":
    for block in event.content:
        if block.type == "text":
            print(block.text)
```

Expect the messages to usually include two things: the release note draft and the outcome of `deploy`, a custom tool that your client runs in the background while the conversation continues. "Usually" matters here, so an exact text match is the wrong check. The line that marks a finished turn is the last one, `Session idle: end_turn`.